**Q: My understanding was that Anthropic's SDK has a single "AWS client" covering everything on AWS. Why am I seeing several names?**

There are three AWS offerings of Claude, and each has its own client:

- Claude Platform on AWS (operated by Anthropic): `AnthropicAWS`, which is in beta. Its name varies by language, for example `AnthropicAws` in TypeScript.
- Amazon Bedrock `bedrock-mantle` (operated by AWS): `AnthropicBedrockMantle`.
- Amazon Bedrock `bedrock-runtime` (operated by AWS): `AnthropicBedrock` or the Bedrock SDK.

Despite its general-sounding name, `AnthropicAWS` is the client for Claude Platform on AWS specifically. Work out which offering you are calling first, then take the matching client. The offerings also differ in base URL and API surface.